**Message threads: billing, rate limits, and rejected requests**

Message threads (beta; `thread` on a Messages API request) leave Claude API pricing and rate limits as they are. Five error codes are specific to threads: `thread_not_found`, `thread_fingerprint_mismatch`, `thread_already_continued`, `thread_continue_in_flight`, and `thread_unsupported_request`. The API returns each of them before the model runs. A request rejected this way consumes no tokens, does not modify the thread, and does not move the thread's expiry time.